**`shared.t1` through `shared.tN`**

The keys `shared.t1` to `shared.tN` in `differentiation.json` hold the source analysis tasks that all tiers share in a social studies lesson adapted by the `k12-lesson-differentiation` skill (anthropics/k12-teacher-skills repository). Each key carries exactly one task. Every key is faceted, meaning split into a part for the teacher and a part for the student:

```
{teacher: "the difficulty and what to watch for, as a plain sentence", student: <the task>}
```

The `teacher` value is a plain sentence giving the difficulty and what to watch for, and the `student` value is the task itself.